**Worked example: turning telemetry off for one project in Claude Code**

Dana's user settings export OpenTelemetry data from all her Claude Code sessions. One scratch repository produces noise on her dashboards, so she writes this to its local settings file, on v2.1.282 or later:

```json .claude/settings.local.json
{
  "env": {
    "OTEL_METRICS_EXPORTER": "none",
    "OTEL_LOG_USER_PROMPTS": "0",
    "OTEL_LOG_ASSISTANT_RESPONSES": "0"
  }
}
```

From that version, project and local settings can't turn telemetry on or choose the content it captures. The blocked names include `CLAUDE_CODE_ENABLE_TELEMETRY`, the enhanced telemetry beta pair `CLAUDE_CODE_ENHANCED_TELEMETRY_BETA` and `ENABLE_ENHANCED_TELEMETRY_BETA`, the four content variables `OTEL_LOG_USER_PROMPTS`, `OTEL_LOG_ASSISTANT_RESPONSES`, `OTEL_LOG_TOOL_CONTENT`, and `OTEL_LOG_TOOL_DETAILS`, and `OTEL_RESOURCE_INCLUDE_HOST`, which adds the machine's name and ID.

A few values survive because they switch something off:

1. `OTEL_METRICS_EXPORTER` set to `none` applies. `none` is accepted for all three exporter selectors, the other two being `OTEL_LOGS_EXPORTER` and `OTEL_TRACES_EXPORTER`.
2. `OTEL_LOG_USER_PROMPTS` set to `0` applies. An off value also works for `OTEL_LOG_TOOL_CONTENT` and `OTEL_LOG_TOOL_DETAILS`.
3. `OTEL_LOG_ASSISTANT_RESPONSES` is dropped even at `0`, since it isn't among the exceptions.

The two accepted values override the same variables in Dana's user settings. They would lose to a value from the environment she starts Claude Code in, from a `--settings` file, or from managed settings.

Her local interactive session shows a notice at startup because the file sets variables in this group. `/status` or `claude doctor` tells her which ones were ignored and which turned telemetry off. Both print variable names and never values.